Forcing two parts of a string to be identical calls for a backreference, which Claude structured outputs don't support:

```json
{ "type": "string", "pattern": "^(\\d)-\\1$" }
```

Lookahead and lookbehind assertions, the word boundaries `\b` and `\B`, and complex `{n,m}` quantifiers over large ranges are excluded as well. Build the regex from anchors or partial matching, groups, the classes `[]`, `.`, `\d`, `\w`, `\s`, and the quantifiers `*`, `+`, `?`, or a simple `{n,m}`. Simple expressions work well in the `pattern` keyword, whereas complex ones might bring a 400 error. Claude 5.5 and earlier models have some different rules.